**Q: I heard Sanofi has an internal AI assistant built on Claude. Is that just a small pilot inside R&D?**

No, Sanofi describes something much wider than an R&D pilot. In a statement on Anthropic's Claude for Life Science Teams page, the company says its internal assistant, Concierge, is powered by Claude and used every day by roughly 60,000 employees. According to Sanofi, those users span every business unit, from R&D to HR to engineering, and it calls Claude "the connective tissue across Sanofi." The company adds two judgments of its own: for its highest-value work, Claude's models "have consistently proven to be the best," and adoption has grown faster than anything Sanofi has ever deployed.